Two tickets land on Gustavo's board for a library's book-recommendation kiosk, which calls Claude Sonnet 5.5 through the Claude API. The first asks what kind of name `claude-sonnet-5-5` is and how it relates to aliases and pinned snapshots. The second asks how long the kiosk can keep using the model. He files both under "versions" and looks for a single answer.

They belong to different Claude Platform pages.

The naming ticket goes to "Model IDs and versioning", which explains how model IDs, aliases and pinned snapshots work: https://platform.claude.com/docs/en/about-claude/models/model-ids-and-versions.

The lifespan ticket goes to "Model deprecations", which gives lifecycle status and retirement commitments for every Claude model: https://platform.claude.com/docs/en/about-claude/model-deprecations. Claude Sonnet 5.5 is Active (legacy), with retirement not sooner than September 28, 2027.

Gustavo splits the label in two and attaches the matching link to each ticket.